Experienced electricians ask a field reference app quick questions, and Claude Opus 4.8 sometimes walks them through basics that they learned as apprentices. The developer responded with a growing list of prohibitions: never define terms, never restate the question, never add background.

Extra prompt instructions can prevent a specific kind of verbosity such as over-explaining, but their form matters. With Claude Opus 4.8, positive examples that show the right level of concision tend to be more effective than negative examples or instructions about what to avoid. The developer can swap the list of prohibitions for a few sample exchanges, each pairing a typical electrician's question with a reply of the length and depth that a working tradesperson wants. Those samples give the model a target to match, which a list of banned habits doesn't supply.